The cost spreadsheet for a board-game rules helper multiplies the input price by 0.10 for any text served from Claude's prompt cache, such as the rulebook that accompanies each question. After the developer tries newer models, the forecast comes out too high.

No single multiplier is right, because the price of a prompt cache read varies by model. As a share of the base input price:

- 2.5% on Claude Fable 5.2 and Claude Fable 5.1
- 5% on Claude Opus 5.6, Claude Opus 5.5, Claude Sonnet 5.6 and Claude Sonnet 5.5
- 10% on other models

The spreadsheet needs a per-model column. Claude Sonnet 5.6, at $2 per million input tokens, reads from the cache at $0.10 per million. Claude Fable 5.2, at $8, reads at $0.20 per million. These percentages cover cache reads only, not cache writes.